`client.beta.environments.create` is the Python SDK method that creates an environment, the sandbox configuration for Claude Managed Agents (beta). It takes a `name`, which should be unique and descriptive so environments can be told apart, and a `config`.

```python
environment = client.beta.environments.create(
    name="python-dev",
    config={
        "type": "cloud",
        "networking": {"type": "limited", "allow_package_managers": True},
    },
)

print(f"Environment ID: {environment.id}")
```

This configuration lets the sandbox reach package registries and code hosts. Reaching other hosts requires adding them to `allowed_hosts`.